Front-desk staff at a hotel chain run a terminal assistant that digs through housekeeping notes. Its developer marks a step as "active" whenever the response has any content, so ten file reads in a row count as activity even though the screen stayed blank.

Anthropic's Python loop for the Claude API sorts `response.content` by block type and sets a `spoke` flag only for what a person can read:

```python
spoke = False
for block in response.content:
    match block.type:
        case "text" if block.text:
            print(block.text)
            spoke = True
        case "thinking" if block.thinking:
            print(f"[update] {block.thinking}")
            spoke = True
        case "tool_use":
            ...  # build the tool_result; spoke is unchanged
```

Non-empty text counts, and so does a `thinking` block with text, which is a progress update. A `tool_use` block only yields a tool result. The example uses `claude-opus-5-6` with `thinking={"type": "adaptive", "display": "updates"}` and the beta `thinking-display-updates-2026-08-18`.